**Paging through a user's Zoom meetings**

Getting the full set of a user's scheduled Zoom meetings means following pages until none remain. The approach in the partner-built Zoom plugin's meeting-lifecycle example requests `/v2/users/${userId}/meetings` with a `page_size` of 300, joins each response's `data.meetings` onto the results, and sends the returned `next_page_token` back on the following call. When that token comes back empty, fetching stops. The Node.js function that does this is `listAllMeetings`, whose `userId` argument defaults to `'me'`. It builds each query like this:

```javascript
const params = new URLSearchParams({
  type: 'scheduled',
  page_size: 300,
  ...(nextPageToken && { next_page_token: nextPageToken })
});
```